DomusAI, the Claude-based internal assistant at fund administrator Alter Domus, lets teams build specialist assistants for their own processes and share them. Teams had built 1,575 at the time of Anthropic's case study. One example came from an accounting team, which built a review agent to run a "Look-up" process across 4,000 GAAP statements. The agent saved approximately 5,000 hours, or 625 working days.